The calendar list endpoints of Zoom Calendar operate on the user's own calendarList. The Zoom plugin's granular scopes reference, in Anthropic's knowledge-work-plugins repository, gives each of the five only an unsuffixed OAuth scope, with neither an `:admin` nor a `:master` variant:

```
Insert   calendar:write:calendar_list
Delete   calendar:delete:calendar_list
Update   calendar:update:calendar_list
Get      calendar:read:calendar_list
List     calendar:read:list_calendar_lists
```

The List scope alone ends in the plural, `list_calendar_lists`.